The `workspace:developer` scope is the one that a Workload Identity Federation rule must have when its access token is used to manage linked customers in Claude Platform OAuth (beta). It is the default scope for a federation rule. Two tasks depend on it: checking a customer's link status and calling the unlink endpoint. For both, the back end authenticates as the OAuth app's operator service account and presents the access token obtained through federation.